# Code review: an EFS request through the Anthropic Python SDK on Amazon Bedrock

A platform serves Claude to end customers on Amazon Bedrock with Enterprise Frontier Safeguards (EFS), which keeps retained prompts and responses in customer-controlled storage. Each end customer has a Bedrock project linked to a user profile that identifies them to Anthropic. A developer submitted this call:

```python
from anthropic import AnthropicBedrock

client = AnthropicBedrock(aws_region="us-east-1")

message = client.messages.create(
    model="us.anthropic.claude-fable-5-2",
    max_tokens=128,
    messages=[{"role": "user", "content": "Hello"}],
    user_profile_id="uprof_011CZkZCu8hGbp5mYRQgUmz9",
)
```

**Blocking: no project is named.** This call can succeed while being served without EFS, and nothing will report it. A wrong or absent profile would fail with a 400 error, but an absent project can pass silently. EFS requests need both IDs, sent to `bedrock-runtime` in the project's Region.

**Fix.** With the latest SDK and its Bedrock package installed, add the header. The SDK's `bedrock-runtime` client calls `InvokeModel` underneath, so that API's header applies, and the SDK's workspace ID argument is no substitute because it doesn't name the project.

```python
message = client.messages.create(
    model="us.anthropic.claude-fable-5-2",
    max_tokens=128,
    messages=[{"role": "user", "content": "Hello"}],
    user_profile_id="uprof_011CZkZCu8hGbp5mYRQgUmz9",
    extra_headers={"X-Amzn-Bedrock-ProjectIdentifier": "proj_abc123def456"},
)
```

**If this code moves to another API.** Placement changes, and each streaming version follows its parent API:

| API | Where the project ID goes | Where `user_profile_id` goes |
| --- | --- | --- |
| `InvokeModel` | `X-Amzn-Bedrock-ProjectIdentifier` header | Body |
| Messages | `anthropic-workspace-id` header | Body |
| `Converse` | `projectIdentifier` in the body | `additionalModelRequestFields` |

AWS SDKs accept the project ID as `projectIdentifier`.

**On a planned follow-up.** The developer mentioned switching to an application inference profile. That can't be done for these calls, since a request naming an end customer's project can't use one.